# Principles and Components Compared in the interview-prep Skill

Two lists organize the interview-prep skill, which ships in the human-resources plugin of Anthropic's GitHub repository anthropics/knowledge-work-plugins. One gives five principles for designing interviews. The other gives four components that make up an interview plan. The principles say what an interview should be like, and the components say what the plan contains.

| Principle | What the skill means by it |
|---|---|
| Structured | All candidates for the role get the same questions. |
| Competency-based | Questions are mapped to specific skills and behaviors. |
| Evidence-based | The interview uses behavioral and situational questions. |
| Diverse panel | Several perspectives are included, since multiple perspectives reduce bias. |
| Scored | Rubrics are used in place of gut feelings. |

The four components are role competencies, a question bank, a scorecard and a debrief template.

Read side by side, the lists overlap in several places. The competency-based principle has a counterpart in the role competencies component, which defines the key competencies for the role. The evidence-based principle is reflected in the question bank, where behavioral and situational questions are provided for each competency. The scored principle corresponds to the scorecard, on which each competency is rated from 1 to 4. That scale is meant to be consistent, and every level comes with a clear description of what it looks like.

The diverse panel principle has no component of the same name among the four. The component closest to the panel's work is the debrief template, which the interviewers use to share what they found.